An engineer at a game studio runs a dashboard that counts the sessions developers ran on their laptops each week. One morning the listing job fails halfway, and his script jumps to the next page to keep moving, leaving a gap in the chart. The response was a 503:

```text
The local-sessions index is temporarily unavailable. Try again shortly.
```

In the Claude Compliance API, this `overloaded_error` comes from the local session endpoints, where "local" means running on a user's machine. It says that session listings are briefly unavailable because of load or a backend condition, and it is transient. The failed call delivered no data, so skipping ahead loses results. The script should keep the same `page` cursor and resend with exponential backoff, starting at 1 second and doubling up to 60 seconds.